A front-end developer builds an internal page that lists documents Claude produced in conversations. Reviewers complain that the rows show strings like `claude_gen_file_abc123` and they can't tell one document from another.

He is displaying the wrong field. The Claude Compliance API endpoint `GET /v1/compliance/apps/chats/generated-files/{claude_gen_file_id}` returns metadata for a file the assistant created via tool use, and two of its fields identify the file in different ways. The `id` field is the opaque generated-file id, a string that isn't meant to be interpreted. The `filename` field is the display name of the generated file.

The list should show `filename` to the reviewers and keep `id` behind each row for later requests. Both fields are always strings, so neither needs a null fallback.